An engineering director budgeting for a coding agent wants a real example of what extra deliberation buys on very hard programming work. Anthropic's article "Reducing cost and improving performance with Claude Platform" supplies one for the effort setting, which tells Claude "how hard to work." According to Anthropic, Claude Fable 5 scored 11.5% at low effort on FrontierCode Diamond, the hardest 50 tasks, for $5.35 per task. At max effort Fable 5 scored 30.9% for $19.00 per task. Changing effort therefore raised the score about 2.7x, or 19 points, for about 3.5x the cost. Anthropic notes that cost versus performance across effort levels on a single model can vary, and it recommends measuring an application's own performance across a sweep of effort levels to understand the tradeoff for that particular task.